Power failed at the brewery-management vendor's server rack while its batch-log assistant was renewing one brewery's Claude tokens. After the reboot, that brewery's renewals raise an error every time, and its stored record has a flag set that no error handler wrote.

The flag came from Anthropic's Python refresh sample for Linked billing (Claude Platform OAuth, in beta). On a stored `ConnectionTokens` record, `on_hold=True` means that the refresh token might have been used. The sample writes it before the token leaves the process:

```python
# Hold first, so that the hold stays if the process stops mid-refresh.
held = replace(tokens, on_hold=True, hold_reason="lost")
save_tokens(connection_id, held)
```

A crash leaves no chance to remove the hold, so each later call for that connection raises `RefreshOnHoldError` and sends nothing. Resending a replaced token after 30 seconds would end the connection. When a lost answer can't be recovered, stop refreshing that customer and link them again.